# Design note: keyless cloud access for Claude Code in GitLab jobs

Claude Code GitLab CI/CD (beta) reaches Amazon Bedrock and Google Cloud's Agent Platform without stored cloud keys. In both designs the cloud trusts an OIDC token that GitLab issues to the job, and a narrowly scoped identity does the work.

**Amazon Bedrock.** The AWS account needs Amazon Bedrock enabled, with access requested for the target Claude models. GitLab becomes an OIDC identity provider in IAM, created if it is absent. An IAM role trusts that provider, and its trust policy covers only the GitLab project and protected refs. Its permissions are least-privilege grants for the Amazon Bedrock invoke APIs. At runtime the job writes `$GITLAB_OIDC_TOKEN` to `/tmp/oidc_token`, the path stored in `AWS_WEB_IDENTITY_TOKEN_FILE`, and assumes the role:

```bash
aws sts assume-role-with-web-identity \
  --role-arn "$AWS_ROLE_TO_ASSUME" \
  --role-session-name "gitlab-claude-$(date +%s)" \
  --web-identity-token "file://$AWS_WEB_IDENTITY_TOKEN_FILE" \
  --duration-seconds 3600 > /tmp/aws_creds.json
```

The resulting credentials are temporary. `jq` extracts `.Credentials.AccessKeyId`, `.Credentials.SecretAccessKey` and `.Credentials.SessionToken`, which the job exports as `AWS_ACCESS_KEY_ID`, `AWS_SECRET_ACCESS_KEY` and `AWS_SESSION_TOKEN`.

**Google Cloud's Agent Platform.** The matching mechanism is Workload Identity Federation (WIF), through which the job impersonates a service account. Three APIs must be enabled: the IAM Credentials API, the STS API and Google Cloud's Agent Platform API. A Workload Identity Pool and provider are created for GitLab OIDC, and a dedicated service account receives the Agent Platform roles. The last grant gives the WIF principal permission to impersonate that account.